# Outbound and Inbound Dependencies Compared

In the code-modernization plugin for Claude Code, every command downstream of `modernize-preflight` assumes that the folder `legacy/$system` is the entire system. Check 6 (Scope boundary) of `modernize-preflight` tests that assumption. When the folder is really a monorepo module, one solution folder, or a subsystem sharing includes with siblings, the command calls the assumption the most dangerous in the run, since nothing else checks it.

The check resolves any symlink first. It then looks for a repository, solution or reactor root above `legacy/$system`, and for manifests or includes inside the folder that reach outside. If either turns up, it reports dependencies in both directions. A standalone repository needs only one line saying so.

| | Outbound | Inbound |
|---|---|---|
| Direction | Code inside depends on source outside | Things outside depend on code inside |
| Typical form | Project or module references, shared includes, a parent build file | Sibling manifests that reference `legacy/$system` |
| Risk | The map and the delta catalog see only `legacy/$system` and silently miss them | Migrating a node in place breaks each of its outside consumers |
| What preflight does | Lists them | Lists the nodes used and says each needs a decision |

The inbound side is called the **blast radius**. Before any in-place change, each node with outside consumers needs an explicit choice among three options:

- keep the node buildable for both old and new consumers during the transition;
- widen the scope so that it includes the consumers;
- schedule the break.